**My loop summarizes everything and swaps in the block. What are the next steps up from that, and does thinking complicate them?**

Two variations build on the basic on-demand compaction loop (beta, `compact-2026-09-04`), where you send the `compaction` parameter and continue from the returned summary. Compaction that keeps recent turns leaves the last turns word for word instead of folding them into the summary. Compaction in the background lets the conversation continue while the summary is being written. You can adopt either one, or combine them.

Thinking matters under a specific condition. If you send thinking blocks back to Claude and use either variation, the interaction between compaction and preserved thinking applies to you, so review those rules before you ship.